**Claude read a user's saved memory on claude.ai and our server got no `tool_call` event. Bug? And is that call lost to us?**

That can happen by design. With **Validate tool calls** on, Claude Enterprise Inference hooks send `tool_call` events to your AI security server before tools run, but they might skip some of claude.ai's own tools. Examples are tools that read the user's own past chats and saved memory, give Claude the local time, end the chat, switch to a larger model, search for other tools, suggest starting research or turning on web search, or list, search for or suggest connectors, plugins or skills.

The call and its result stay in the conversation, so the next `prompt` event from that conversation includes them, if there is one.